Adjusting how Claude is configured in Slack is a separate job from classifying spend. Project tags, a beta in Claude Enterprise, put your organization's codes on claude.ai projects for usage and cost reports, and Claude's Slack settings are unrelated to them. When the change you want concerns Claude's settings in Slack, the interface to call is the Claude Tag API.